**What Gradle line pulls the Zoom Meeting SDK into the Android side of a React Native app?**

The partner-built Zoom plugin for Claude, in the GitHub repository anthropics/knowledge-work-plugins, includes Android setup notes in its React Native Meeting SDK skill. Those notes give this line as a representative dependency, taken from the SDK package example:

```gradle
implementation('us.zoom.meetingsdk:zoomsdk:6.7.2')
```

The coordinates are `us.zoom.meetingsdk:zoomsdk`, and the example's version is `6.7.2`. Because the line is only representative, the notes attach a warning: "Always verify against your app's RN/Gradle/Kotlin compatibility matrix." RN stands for React Native, so check the dependency against the React Native, Gradle and Kotlin versions your own app uses before adopting it.